"I dropped the level and the answers are just as long" is an expected result on Claude Fable 5.2. Reply length and tone respond to prompting, and the level has little effect on length. What the level does set is how much thinking happens, how many tools get called, how long each turn runs, and how many tokens are used. That setting is called effort, and it should be adjusted alongside the prompt.